Stored and served are separate states for a plugin version in a Claude Enterprise organization. A plugin can be pinned to an earlier release, in which case members get that release while a newer one is kept unserved. The Plugins API list response reveals this through two `pluginver_` IDs and a flag: the earlier release appears in `served_version_id`, the newer one in `latest_version_id`, and `served_version_pinned` is `true`.